When can backups of a compromised MCP tunnel's credentials be destroyed in Claude Enterprise? The condition is that no install relies on the certificate authority (CA) any longer; at that point remove every backup, but hold on to any evidence copy. The live copies are handled per install, working with that install's own name, directory, and cluster context. Both actions are part of deleting the stored credentials, which keeps the old CA out of a new install.